`CLAUDE_CODE_AUTO_COMPACT_WINDOW` is ignored by Claude Desktop's Code tab on Anthropic's API when two conditions hold: its value is under 200K, and it is in the user's own settings beside a gateway address. Claude Code 2.1.332 made this change on November 25, 2026. Users in that situation were directed to the `/autocompact` command instead.